Private-markets firms planning how to introduce Claude to their investment teams can draw on demos and adoption best practices from real firms, with Apollo as the named example. Victoria Yeow, Private Equity Principal at Apollo, is a featured speaker alongside Anthropic's Peter Nolan and Jonathan Kim in the session that presents this material. Anthropic makes it available on demand under the name "Claude for Investing Teams."